**Tracing Claude Code spending to a skill**

When a `/` command or the Skill tool activates a skill in Claude Code, requests are labeled with that skill in the OpenTelemetry metric `claude_code.cost.usage`, and a subagent spawned from there inherits the label. Requests with no active skill have none. Real names are shown for user-defined, bundled, built-in, and official-marketplace plugin skills. Skills from third-party plugins may read `"third-party"`; starting with v2.1.348, setting `OTEL_LOG_TOOL_DETAILS=0` is what hides those names. The label is the `skill.name` attribute.